A warehouse inventory assistant written in C# streams its replies from the Claude API. Its developer keeps a string builder for text fragments, a buffer for pieces of tool input, and separate variables for the stop reason and usage. The stitching code keeps growing, and every change risks a new bug.

None of that code is needed. When streaming with the Claude API C# SDK, the SDK itself builds the final `Message`, including its content, tool inputs, stop reason and usage. A developer should not assemble the message from delta events, the partial updates that arrive during a stream.

If the assistant needs only the finished result, one line is enough:

```csharp
Message message = await client.Messages.CreateStreaming(parameters).Aggregate();
```

If it also reacts to events, it reads them through `.CollectAsync(aggregator)` with a `MessageContentAggregator` and then calls `aggregator.Message()`.